**Q: Claude edited some files, and then I asked a follow-up question that changed nothing. That second turn wiped my Replay Theater replay, didn't it?**

It didn't. In the Replay Theater mod for Claude Code, a turn with no edits keeps the previous replay. A replay stays available until the next turn that edits files, so after a plain follow-up question you can still type `/replay` and step through the earlier edits.

There is a separate limit on how long a replay lasts. It is kept in memory for the current session only, and it is lost when Claude Code restarts or when the plugin reloads.